Sharing consumers' "nonpublic personal information" (NPI) for marketing faces substantive federal restrictions that an exemption from state privacy law does not remove, according to the use-case-triage skill in Anthropic's claude-for-legal privacy-legal plugin. By the skill's account, those limits reach financial institutions as well as their non-affiliated third parties, and the triage question concerns both NPI and financial account data. The federal regime that the skill names for this category, in its Step 3 overlay check, is GLBA / Reg P.